**I'm new to this. I listed the versions in my Managed Agents memory store on Amazon Bedrock and only got some of them. How do I fetch the rest, and what order are they in?**

The beta List Memory Versions endpoint on Amazon Bedrock returns results one page at a time. The response has two fields. `data` is the array of memory versions on the current page, with the newest first. `next_page` is an opaque cursor that starts with `page_`. Pass that cursor unchanged in the `page` query parameter of your next request:

```
GET /anthropic/v1/memory_stores/{memory_store_id}/memory_versions?page={next_page}
```

Repeat this until `next_page` comes back as `null`, which means that no results remain. Because the cursor is opaque, take it from a previous response rather than building one yourself.